**Q: A friend told me Claude can now turn a description of an object into an actual 3D design. Is that right, and what is it called?**

Your friend is right. The feature is called Claude 3D Builds, and Anthropic introduced it in beta on Dec 21, 2026. Anthropic summarizes it in one sentence: "Describe an object you want to make, and Claude designs a 3D model you can refine, test, and build." The first model Claude produces is a starting point. You can go on to refine the design, test how it behaves, and then build the physical object. Anthropic labels those three stages "Design it," "Try it," and "Build it."